**Our scanner gives every evaluation its own ID. How do I tie a denied Inference hooks request back to that ID later?**

Send it as `reference_id` in the deny verdict. For Inference hooks, which only Claude Enterprise organizations can use, this field holds your AI security server's own identifier for the evaluation. It gets recorded on the denial's `inference_hooks_request_denied` compliance activity, and the end user never sees it.

```json
{
  "action": "deny",
  "reference_id": "scan_01HXPT4R9V"
}
```

The value is a string or null, at most 50 characters long, drawn from `[A-Za-z0-9._:/-]`. Spaces and characters such as `@` fall outside that set. The identifier must stay opaque, so don't build it from request content or personal data.